**My agent explores for ages and usually first asks the advisor around turn 8. Is a turn-2 reminder harmless?**

Your workload matches the case where performance dropped. Anthropic tested a turn-2 nudge, a user message reminding the executor model to consult the advisor model, with the Claude API's advisor tool (beta). On workloads whose first advisor call normally came at turn 7 or later, the nudge correlated with a drop of 3 to 4 percentage points in task performance. The outcome differed on a browse workload with an 86 percent baseline call rate, where advisor use rose at no cost to task performance. If your executor reliably starts calling at turn 8, place the reminder later than turn 8.